**Native audio in the QuickDesign UGC video pipeline**

The QuickDesign skill, published in the anthropics/claude-plugins-community repository on GitHub, includes a pipeline document for UGC (talking-avatar promo) videos at `quickdesign/skills/quickdesign/pipelines/ugc-video.md`. Its method builds a video from several short segments, each rendered by Seedance 2.0 reference-to-video (R2V, model slug `seedance-2.0-r2v`). The document contrasts this with legacy chains, in which speech comes from TTS (text-to-speech) and lipsync is applied as a separate stage, and it argues that its own method wins on five counts: native audio per segment, voice continuity, cost, speed and visual coherence.

The first two counts concern sound. According to the document, Seedance 2.0 produces the dialogue audio for a segment itself. The audio matches the speech quoted in the prompt and is lip-synced inside that segment, which removes the need for a separate TTS and lipsync step.

Continuity of voice across segments comes from an `audio_urls` reference. The audio of Segment 1 is extracted and handed to Segments 2..N through the CLI flag `--reference-audio`, and Seedance 2.0 then matches the voice character natively. As evidence, the document reports that in its validation the ZCR measurement stayed within about 0.001 of the Segment 1 baseline.

The older approach is not offered as an alternative. TTS + voice-clone + lipsync chains are retired in the QuickDesign skill, and the pipeline instructs Claude not to propose any such chain and to rely on `audio_urls` instead.